A benefits analyst at a health plan reads about a vendor that rebuilt itself around Claude and wants to know what the company actually makes. The company is League, which Anthropic's Claude Enterprise case study describes as a medium-sized healthcare company in North America. League builds the consumer health experiences that health plans and providers put in front of their members. For almost 12 years it has built digital products for organizations that answer to regulators: benefits navigation, care programs and member apps, which run on protected health information. That background explains League's starting point with AI, since every new tool at the company clears a high compliance bar before it touches real work.